**What do CAIS citations look like in Claude for Financial Advisors documents, and where's the session ID?**

A document from Anthropic's Claude for Financial Advisors plugin writes each CAIS citation in a fixed bracketed form and also carries a CAISey session link:

```
[CAIS citation <citation_id>: <document>, page <pages>]
https://members.caisgroup.com/caisey/<session ID>
```

The citation ID sits inside the brackets, followed by the name of the cited document and the page or pages. The session ID is not in the brackets. It is the last part of the session link for the thread that the citation came from. Claude uses these two IDs together when an advisor asks to see the cited page.